**Limits of rules in `.claude/claude-security-guidance.md`**

`.claude/claude-security-guidance.md` holds plain-language rules for the model-backed reviews of Claude Code's security-guidance plugin. Those rules are guidance for the reviewer, not deterministic guardrails. When the reviewer notices a violation, the plugin surfaces it as a finding for Claude to fix. It does not block the write, and it does not guarantee that every violation is caught. For hard enforcement, pair the plugin with a hook that blocks the edit or with a CI check.